**What still confines Claude's file tools without a sandbox in Claude Desktop**

A Claude Desktop Code session has no sandbox for shell commands on Windows, on Linux machines missing `bubblewrap` and `socat`, or when `allowedEgressHosts` contains `*` and `allowedWorkspaceFolders` is unset. File tools and shell commands are treated differently in these situations. Claude's file tools remain confined, and the key responsible is `blockReadsOutsideWorkingDirectories`. Shell commands get no such protection from it: no files are hidden from them, and approval is needed for only some of them.